**Letter to a new teammate: your first prompt-caching estimate on the Claude API**

You asked why I sent back your estimate of what prompt caching could save us. We call that number a savings ceiling, the most a change could take off the bill, and yours started from the wrong quantity.

You took `uncached_input_tokens` from the usage report and treated all of it as cacheable. That field measures input that wasn't cached, but some of that input never can be. Payload that is unique to one request, such as the customer's question or the record being processed, has nothing to match on the next call. Open the code that builds our requests and split the input in two: the part that is shared and byte-stable across requests, and the part that changes each time. Blend that code profile with the measured figure. Only the first part, the would-be prefix, counts.

Caching doesn't make the prefix free either. It re-bills those tokens at the cache-read rate, which is a fraction of the base input price. The fraction differs from one Claude model to another, so look it up on the Pricing page for the model we actually call.

Don't be surprised if the answer shrinks a lot. Two kinds of workload have little to gain: one whose input is mostly per-request payload, and one that already caches well. A small ceiling there is the accurate one.

Before you send the revision, compare it with Anthropic's published results. Agent loops with high cache hit rates show a several-fold cost reduction, and the Cost Optimization page has the current figures. If your estimate for our workload goes beyond that range, recheck the split.